A meeting-notes product has stopped sending one client's Claude API requests with zero data retention (ZDR). The client doesn't have Enterprise Frontier Safeguards through the company, so the developer now wants to clear the eligibility record and is looking for a delete call.

The removal is an ordinary update to the client's user profile. The ZDR eligibility mark is the `efs_edc_20261119` key in `policy_attestations`; set it to `null` and pass the beta that was used for marking, `platform-efs-attestation-2026-11-05`. In the Python SDK, `null` is written `None`, and you call the beta method with your own profile ID:

```python
client = anthropic.Anthropic()

profile = client.beta.user_profiles.update(
    "uprof_011CZkZCu8hGbp5mYRQgUmz9",
    policy_attestations={"efs_edc_20261119": None},
    betas=["platform-efs-attestation-2026-11-05"],
)

print(profile.policy_attestations)
```

After the update, `efs_edc_20261119` is absent from `policy_attestations` in the response, which the printed output lets the developer confirm.